**I piped a sample request into my Agent Proxy hook and it exited 2. Nonzero means the test failed, doesn't it?**

Not for this program. A request hook for the self-hosted Agent Proxy answers through its exit code: 0 passes the request, 2 blocks it, and 3 responds to it. A test run succeeds when the hook exits 0, 2, or 3 well within its timeout. Exit 3 carries an extra condition, which is that the hook must have written a complete HTTP response.

To read the code, run this right after the test command:

```sh
echo $?
```

Any other exit code would make the running proxy answer 503.